The Batch API remains usable in a workspace with Anthropic Human Review off, with one exception. Anthropic Human Review is the review of automated safety monitoring findings by a small Anthropic team. The exception covers organizations that have a Legacy Zero Data Retention (ZDR) arrangement, and it includes their workspaces that have moved to Enterprise Frontier Safeguards. An organization in that position can use the Messages API instead, or send its batches from a workspace that has Anthropic Human Review on.